`budget_tokens` belongs to manual extended thinking, which Claude Fable 5.2 rejects with a 400 error. Messages API code coming from Claude Opus 4.6 or earlier must delete this setting and choose an effort level in its place:

```text
thinking: {type: "enabled", budget_tokens: N}
```

The same migration removes three more request parameters: `temperature`, `top_p`, and `top_k`.